**Q: We have a large library of prompts tuned for Claude Sonnet 5. Do I have to rewrite them all before moving to Claude Sonnet 5.5? And can Sonnet 5.5 take over our toughest multi-hour jobs too?**

A rewrite shouldn't be necessary. Prompts written for Claude Sonnet 5 should perform well on Claude Sonnet 5.5 without changes, and the prompting patterns for Claude Sonnet 5 are still a reasonable place to begin. From there, adjust for whatever you actually observe, such as turns that run longer or shorter than before, or a model that pauses partway through a coding task.

As for your toughest jobs, the hardest long-horizon work is better given to an Opus model than to Claude Sonnet 5.5.